**Q: I heard the MCP tasks proposal introduced `beginCallTool`. Does that mean all my plain `callTool` calls would have needed rewriting?**

No rewrite was intended. SEP-1686 (Tasks, created 2025-10-20) doesn't alter basic request semantics, so the existing form continues to work:

```typescript
const result = await client.callTool(
  {
    name: "analyze_dataset",
    arguments: { dataset: "large_file.csv" },
  },
  CallToolResultSchema,
);
```

Only the internals move. In the proposal's non-normative TypeScript pseudocode, written against the v1 SDKs, `callTool` is refactored to reuse `beginCallTool`, the new low-level method that starts a tool call and returns a `PendingRequest`:

```typescript
const request = await this.beginCallTool(params, resultSchema);
return request.result();
```

`beginCallTool` is there for callers who want more granular control. SEP-1686 is kept as a historical record of the experimental tasks feature shipped in the `2025-11-25` Model Context Protocol specification.